**The tool use lifecycle on the Claude API, step by step**

The tool use lifecycle is the sequence by which Claude and an application cooperate through the Messages API. It has four steps:

1. The application sends a request that carries a `tools` array alongside the user message.
2. Claude, having determined that a call is needed, responds with a `tool_use` content block.
3. The developer's code runs the tool.
4. A second request returns the tool's output in a `tool_result` block.

Claude acts in step two, and the remaining three steps belong to the application.